Exactly one configuration of a self-hosted Claude Managed Agents server receives model replies without streaming, and every other configuration streams them. An operator reaches that configuration either deliberately or through a default, because the `bedrock-invoke` and `vertex-raw-predict` formats start with streaming disabled. The configuration in question is the `gateway` provider with its `streaming` setting, `inference.gateway.streaming`, turned off. Knowing which case applies matters when only long replies fail, since the fix differs with and without streaming.